**Q: Getting `Unknown command: /auto-mode-setup` in Claude Code. Fix?**

Check these three causes:

* **First session after an install or upgrade:** start a new session.
* **Outdated version:** run `claude --version` in your shell and update if you're below your plan's minimum. Pro, Max, Ultra, and Team need v2.1.228 or later (v2.1.233 or later on native Windows). Enterprise plans and Claude Console API keys need v2.1.283 or later.
* **Telemetry off, a third-party provider, or Claude apps gateway:** before v2.1.304, the command isn't available in sessions where feature-flag fetching is off. If your session is one of them, update Claude Code to v2.1.304 or later.

Once it's available, the command drafts `autoMode.environment` entries for the auto mode classifier.